# Design Note: `DetailedTask` in the MCP Tasks Extension

A task in SEP-2663 (the MCP Tasks Extension proposal, created 2026-04-27, status Final and preserved as a historical record; the current specification is authoritative) represents a `tools/call` request that a server runs asynchronously. The base `Task` interface carries operational metadata such as `taskId`, timestamps and `status`. Payloads that depend on the status are added by five derived TypeScript shapes, one per status value.

```ts
export type DetailedTask =
  WorkingTask | InputRequiredTask | CompletedTask | FailedTask | CancelledTask;
```

Both `tasks/get` responses and `notifications/tasks` notifications use this union, so either one delivers the complete task state, including a terminal result or pending input requests.

| Shape | `status` | Extra field |
| - | - | - |
| `WorkingTask` | `working` | none |
| `InputRequiredTask` | `input_required` | `inputRequests` |
| `CompletedTask` | `completed` | `result` |
| `FailedTask` | `failed` | `error` |
| `CancelledTask` | `cancelled` | none |

Two shapes add nothing beyond fixing the status: `working` means the request is being processed, and `cancelled` means it was cancelled before completion.

The other three inline their data. `CompletedTask.result` is declared as `JSONObject`, but its structure follows the result type of the request that started the task. A task created from a `CallToolRequest` therefore holds a `CallToolResult` structure. `InputRequiredTask.inputRequests` contains the server-to-client requests that have to be fulfilled during execution. Its keys are arbitrary identifiers that exist to match each request with its response. `FailedTask.error` holds the JSON-RPC error that caused the failure.